The identical-config cost spread is the range of costs seen when the same configuration is run repeatedly. It decided how to read one measured prompt cleanup in a cost-reduction search for a Claude-powered app. Both cleaned-prompt configurations saved no money, and both fell inside the spread later measured for the incumbent, the configuration they were meant to replace. The claim that cleanup "cost more" was therefore within noise. The solid finding was that the cleanup entirely missed the cost interval registered for it beforehand.